Before approving a sprint, the lead on a ski-resort concierge bot wants to know how much code depends on fixed thinking budgets, without anyone changing a line yet. The bot calls the Claude API with extended thinking (`budget_tokens`), which is deprecated on its model, Claude Opus 4.6.

The `/claude-api` command can take on that survey. This prompt asks what would break and tells it to leave the code alone:

```text
/claude-api check what moving off extended thinking changes in this project, as https://platform.claude.com/docs/en/build-with-claude/extended-thinking/migration describes. Don't edit code.
```

Once the lead has seen the scope, a second prompt asks for the move to adaptive thinking, the mode that uses `thinking.type` `"adaptive"` and `output_config.effort`:

```text
/claude-api migrate from extended thinking to adaptive thinking in this project, as https://platform.claude.com/docs/en/build-with-claude/extended-thinking/migration describes
```

The migrated bot should still be tested on real requests before traffic moves.